Approved-only operation of Claude Tag, where Claude answers in Slack only in channels that the organization has signed off on, combines two changes: Claude is turned on in each approved channel, and the default is set to off. It is needed because any member can invite Claude to a public channel. Enable the approved channels first, since the steps that switch the default off turn Claude off in channels that are in use. The per-channel work uses the Claude Tag API, a beta for Claude Enterprise organizations only.